**Finding which hosts a Claude Tag domain entry covers**

*I'm new to Claude Tag and looking through our Activity Feed. Someone added a domain entry to a Bundle, and I'd like to know which hosts it applies to. Where in the event do I look?*

Look at the `hosts` field. In `ccr_agent_proxy_rule_created` (recorded when the entry is added) and `ccr_agent_proxy_rule_updated` (recorded when it changes), `hosts` holds the domain entry's hosts as they are after the change.

Check `hosts_truncated` too, since `true` means that a long list was cut. The field is also empty, whatever the change was, if your organization uses a customer-managed encryption key or couldn't be checked for one. Changes made in claude.ai and through the Claude Tag API (beta, Claude Enterprise organizations only) record these same events.